After updating Claude Desktop across her fleet, Bridget expected every Windows PC to connect to servers through Microsoft's SSH program. Long-used servers still connect the old way, and one older PC ignores her setting entirely.

Claude Desktop has two clients for SSH remote sessions, an OpenSSH client and a built-in one, chosen with `sshTransport`. With that key unset or `auto`, a host that the device has reached only with the built-in client stays on it, unless the cause was temporary. Setting `sshTransport` to `system-openssh` moves such hosts on a device with a usable client.

The older PC is a different case. A device with no usable OpenSSH client and no `sshClientPath` uses the built-in client for every connection, whatever `sshTransport` says. Bridget installs Microsoft OpenSSH 9.4 or later there.